**A colleague told me Anthropic's Playground plugin can be used to review a document and accept or turn down individual suggestions. Is that true?**

Your colleague is right. The Playground plugin's `document-critique` template is for document review, and it presents suggestions with an approve/reject/comment workflow. The reviewer has those three actions available for suggestions: approving, rejecting and commenting. The `document-critique` template is one of four in the playground skill, alongside `design-playground`, `data-explorer` and `concept-map`. A playground is a self-contained HTML file that ends in a prompt output with a copy button, and the user copies that generated prompt back into Claude when finished.